An architecture firm's clients sketch on a shared drawing surface during design calls. Dmitri, the firm's web developer, wants his layout to respond when that surface changes status and when another participant starts or stops it. The Zoom Video SDK for Web has two whiteboard events for this:

```typescript
client.on('whiteboard-status-change', (status: WhiteboardStatus) => {});

client.on('peer-whiteboard-state-change', (payload: {
  action: 'Start' | 'Stop';
  userId: number;
}) => {});
```

`whiteboard-status-change` fires when the whiteboard status changes and passes a bare `WhiteboardStatus` value. `peer-whiteboard-state-change` fires when a peer's whiteboard state changes; its `action` is either `'Start'` or `'Stop'`, and its `userId` is a number. Dmitri branches on `action` in the second handler. The events reference in the Zoom plugin, a partner-built Claude plugin in Anthropic's knowledge-work-plugins repository, documents both.